Reading what was said in a cloud Cowork session or a Claude Tag session involves two kinds of data: metadata that shows which sessions exist, and the transcript of a single conversation. For Claude Enterprise organizations, the Compliance API serves each kind from its own endpoint. Metadata comes from `GET /v1/compliance/apps/sessions/remote`. A transcript comes from `GET /v1/compliance/apps/sessions/remote/{session_id}/messages`, one session at a time, with the session's ID placed in the path.